**Q: Can I reject a cost-saving prompt idea for my Claude agent without running the eval at all? Rounds aren't free.**

Sometimes, yes. When the hill-climb goal is lower cost and the candidate change is prompt text, price the instruction before testing it. Its price is the input tokens it adds to each request multiplied by the number of requests per eval case. Set that figure against the saving you predict.

Suppose a 300-token rule is sent on all 10 requests of a case. It adds 3,000 input tokens per case. If you expect it to remove about 2,000 input tokens per case, it loses on paper, and you can drop it without spending a round (one change followed by an eval rerun).